**How to add a second repository to a running Claude Code cloud session**

Suppose you are working on your fork of an open-source project in a Claude Code cloud session, and partway through you want the upstream project available too. Three changes from late September 2026 bear on this task.

1. **Check the GitHub connection.** Go to Settings › Connectors › GitHub. Claude Code 2.1.282 (September 24, 2026) added a status display for the Claude GitHub App there. It showed whether the app was installed and reachable for your account, and it gave steps to connect, install or reconnect. Follow those steps if the app is missing or unreachable.

2. **Attach the upstream repository.** A fork and its upstream have different GitHub owners. Version 2.1.282 added attaching a repository from a different owner to a running cloud session that already had one, with a fork's upstream as the example in the release notes. Sessions started from Slack were included, so the step does not depend on where the session began.

3. **Know what your access gives you.** The repository you add might be private, with your GitHub account able to read it but not push to it. Claude Code 2.1.283 (September 25, 2026) improved this case: such a repository attached to the running session for reading. It can serve as reference material, and the attachment is for reading because that is the access your account holds.

The two repository changes address separate conditions. The 2.1.282 addition concerned who owns the repository, and the 2.1.283 improvement concerned a private repository where your account has read access only.